**Platform team applies agents from the terminal, app team writes SDK code. Do we need two copies of each agent?**

One is enough. `ant apply` (in `ant` CLI 1.30.0 or later) turns a file into an agent resource on the Claude API, and you run that agent by starting a Claude Managed Agents session. Sessions can be started from the `ant` CLI or from a Claude SDK. Your platform team can try the agent from the command line, and your app team can run the same agent from code.

The committed lockfile, `claude-lock.json`, is a useful shared reference. It records the ID of the agent each file created, along with the organization and workspace where the resources live.